# Worked Example: Reviewing a Newsletter Draft

Suppose an adviser's draft newsletter shows past returns beside an index, includes a projection, and contains this sentence: "This risk-free strategy will outperform." The review below applies the SEC compliance checklist (July 2026 snapshot) from the compliance skill of Anthropic's Claude for Financial Advisors plugin.

**Wording.** "Risk-free" is on the red-flag list, which holds for every audience and channel. That list also includes "guaranteed," "assure," "promise," "no risk," "can't lose," and "safe" used as an absolute. "Will outperform" matches a second pattern, "will" plus an outcome, as does "will grow." The checklist prefers "seeks to," "designed to," or "historically has."

**Disclosures.** For the returns, the performance template says four things: past performance is not a guarantee of future results; all investing involves risk, including possible loss of principal; performance is net of fees unless otherwise stated; and the benchmark is shown for comparison, with the note that one cannot invest directly in an index. For the projection, the forward-looking template reads: "Projections and forward-looking statements are hypothetical in nature, do not reflect actual results, and are not guarantees of future results." Both are adapted to the firm's approved language.

**Verdict.** Findings are sorted by a three-level rubric.
- *Fail*: the content violates a general prohibition or a specific rule requirement as written and must be fixed before sending.
- *Flag*: there is a likely problem, or one turning on context the review does not have, that a disclosure, qualifier or rewording may resolve. The fix is shown.
- *Note*: the content is acceptable as written but worth the reviewer seeing, because a best-practice improvement is available.